"We'll move both Sonnet services to one cloud," says the lead of a fitness coaching app whose meal planner runs on Claude Sonnet 4.5 and whose workout writer runs on Claude Sonnet 4. Without a model change, that plan doesn't work, because the two retired models survive in different places. Claude Sonnet 4.5 is retired except on Amazon Bedrock (bedrock-runtime). Claude Sonnet 4 is retired except on Claude Models on Google Cloud (Google managed).

Their numbers match: each has a 200K-token context window and 64K max output, and each has a base price of $3 input and $15 output per million tokens (MTok). Migrating both services to a latest model such as Claude Sonnet 5.6 removes the split and brings a 1M-token context window, 128K max output and $2 / $10 per MTok.